**Q: I clicked a file's ask button in Claude Code's diff pane, then a scheduled prompt fired before I typed anything. Did it use up my file?**

The file is still armed. In the diff mod, arming a file means its hunks go with your next prompt as context, once. The `prompt.submit` hook checks the armed file again, adds its hunks to the prompt's context and disarms it. A task's notice, a scheduled prompt or a peer's message leaves it armed.

The end of a turn is handled by a separate hook, `turn.complete`. When a main-loop turn ends with the pane seen, it has the next poll ask a version control system other than git for its `revision` anew.